**Review comments on a vendor's draft onboarding guide for a Claude connector**

The draft explains how customers add the vendor's MCP server, which is listed in Claude's Connectors Directory. Four sentences need changes.

> "Everyone opens the directory at claude.ai/customize/connectors."

That address is right for a person's own account. Add the second route: Owners on Team and Enterprise plans use **Organization settings > Connectors**, at claude.ai/admin-settings/connectors.

> "Once your admin adds the connector, the whole company is signed in."

Adding and connecting are separate steps on Team and Enterprise plans. An Owner adds the connector for the organization, and members afterward connect with their own accounts. Tell readers to expect that second step.

> "Only an Owner can ever add it."

Enterprise plans have an exception. A member there can add a connector too, provided the member's custom role includes managing the organization's libraries. Please state the exception and tie it to Enterprise.

> "Click the help link during setup to reach our support site."

Remove this sentence. The help-docs link in Claude's in-product connector setup flow isn't customizable by partners, so the guide can't promise that it leads to the vendor's site. Put the support address in the guide itself.

One more note concerns the sidebar, which claims that the directory listing runs on better infrastructure than a custom connector. Directory connectors and custom connectors run on the same infrastructure in Claude, so the sidebar should go.